**Q: New to the employment-legal plugin. How do I start an investigation, and what should I have ready?**

Run `/employment-legal:investigation-open`, or say "open an investigation" or "start an investigation into". Any of these triggers Mode 1 of the internal-investigation skill in Anthropic's claude-for-legal repository, the mode that opens a new matter. Its intake step asks in a single block for:

- the allegation or concern in plain terms
- the complainant, or the trigger (complaint, tip, audit, manager observation)
- the respondent or subject
- the approximate timeframe of the alleged conduct
- whether the investigation is attorney-directed
- the investigation type
- representation and employer status, meaning union or collective bargaining coverage and whether the company is a public employer

If the investigation is not attorney-directed, the skill has Claude flag the privilege risk before proceeding.